**"Document modification workflow": a conditional workflow written out**

"Document modification workflow" demonstrates the conditional workflow pattern for Agent Skills on Claude Platform, in which Claude first determines the task type and then follows the matching branch.

```markdown
1. Determine the modification type:

   **Creating new content?** → Follow "Creation workflow" below
   **Editing existing content?** → Follow "Editing workflow" below

2. Creation workflow:
   - Use docx-js library
   - Build document from scratch
   - Export to .docx format

3. Editing workflow:
   - Unpack existing document
   - Modify XML directly
   - Validate after each change
   - Repack when complete
```

Should workflows like these become large or complicated with many steps, consider moving them into separate files and telling Claude to read the one that fits the current task.